**Q: Two things for a history lesson built with the `k12-lesson-plan-creation` skill: how do I present a document excerpt, and how do I stop a question from landing on a different page than its answer space?**

The skill's `lesson.json` (anthropics/k12-teacher-skills) has a block for each need. A `source_card` holds a primary or secondary source excerpt that students read, with its title, author and date plus the excerpt text. A `group` keeps a task's prompt, stimulus, supports and answer box together so that a page break never separates them. The schema gives these shapes, with `?` marking optional fields:

```
{type: source_card, title, author?, date?, origin?, excerpt}
{type: group, blocks[]}
```